`live-dashboard.md` is the file in the Claude for Manufacturing plugin that defines its live dashboards, which are used for the Operations and Quality pages. These dashboards are the plugin's own pages, and they live in the user's Claude account. When a plant also has a dashboard in SharePoint or a BI tool, the plugin's dashboards sit beside it and never write into it, according to the plugin's command-center guidance.